Moving a customer's mailbox between servers takes an email provider's Go agent ten minutes or so. Support staff would like the agent to check DNS records and answer questions during the move, not hang until it ends.

On the Claude Messages API, async tools allow this. The agent's code replies to the migration call immediately with a running `tool_result`, tracks the job, and sends the final result later. In the Go SDK, the required wait tool is a variant of a `tools` entry named `OfWaitTool20261101`:

```go
client := anthropic.NewClient(option.WithMaxRetries(10))

// entry in tools
{OfWaitTool20261101: &anthropic.WaitTool20261101Param{MaxWaitSeconds: anthropic.Int(600)}}

// field on the first anthropic.ToolResultBlockParam
Status: anthropic.ToolResultBlockParamStatusRunning
```

The variant takes a pointer to `WaitTool20261101Param`, and the limit is wrapped in `anthropic.Int`. That limit is the longest single wait, and the Go code applies it because the API measures no timeout. Ten retries protect a running migration's loop from a short overload. Don't combine `Status` with `is_error`.